**Build for Claude**

Build for Claude is the path for anyone making a plugin or connector that other people will use. You build a plugin that people use inside Claude, and you list it in Anthropic's directory. A plugin is a shareable package that bundles skills, connectors, and more for chat, Cowork, and Claude Code.